**Getting every read back inside one turn**

A household's estate brief needs a CRM read, an estate-plan read and a tax look-back read (the latter two from Wealth.com), plus a read for every connected custodian, portfolio or alts platform. For all of those results to arrive within the same turn, Claude is told to issue one `Agent(claude-for-financial-advisors:source-extract)` call per read, all in one message, each in the foreground with `run_in_background: false`. That dispatch of `claude-for-financial-advisors:source-extract` subagents covers Steps 1 through 4 of estate-and-tax-brief, a skill in Anthropic's Claude for Financial Advisors plugin.